**Briefing: what goes into and comes out of the ux-copy skill**

*Subject.* This briefing covers ux-copy, the skill in Anthropic's Design plugin that has Claude write or review interface text.

*What the team provides.* The skill asks four things of the requester. Context identifies the screen, flow or feature. User state describes the person's goal and how they are feeling. Tone might be formal, friendly, playful or reassuring. Constraints include character limits and platform guidelines.

*What connected tools add.* Two behaviors depend on connectors. If a knowledge base is connected, Claude is told to pull the team's brand voice guidelines and content style guide and to check for existing copy patterns and terminology standards. If a design tool is connected, Claude is told to look at the screen context in Figma, so as to understand the full user flow, and to check the design for character limits and layout constraints.

*Standards applied.* The skill names five principles: Clear, Concise, Consistent, Useful and Human. In practice the copy should say exactly what it means without jargon or ambiguity, spend the fewest words that convey the full meaning, and keep the same terms for the same things everywhere. Every word should help the user toward their goal, and the voice should be that of a helpful person, not a robot.

*What the team receives.* The output template has four sections:

- **Recommended Copy** gives the proposed text.
- **Alternatives** lists options A, B and C in a table with copy, tone and "Best For" columns.
- **Rationale** says why the copy works, with reference to user context, clarity and action-orientation.
- **Localization Notes** tells translators about idioms to avoid, character expansion and cultural context.